JetBrains counts security among its biggest uses of Claude Fable 5, according to CTO Vladislav Tankov in an August 2026 Anthropic interview. The company runs white-box testing against its own products to find vulnerabilities, and Tankov said Claude Fable 5 supports this work rather than blocking it. Its security team is also preparing for people outside the company to probe JetBrains products with Claude Fable 5 or similar-class models. He called that preparation important because JetBrains serves large enterprises in regulated industries.